A hook can reach all users of Claude Desktop on 3P by traveling inside a plugin, either in its manifest or in its `hooks/` folder. After the app fetches the plugin's marketplace, every session runs the hook no later than the first message. This method has one gap: in local Code sessions, `disableAllHooks` in a user's or a project's Claude Code settings switches the hook off. To set it up, list the marketplace in `allowedPluginMarketplaces` and give `installationPreference` the value `"required"`.